The day on which a security control attestation was due to stop taking effect is reported by the Claude Compliance API as an ISO 8601 date in UTC. No date is present if the attestation was cleared or if it never had an end date, so a parser should handle the gap. The field is called `review_date`, and it is part of the `org_security_control_attestation_updated` activity that `GET /v1/compliance/activities` lists.